**The `durable_objects` block in `wrangler.jsonc`**

The Durable Objects block in the `wrangler.jsonc` of the Cloudflare Workers MCP (Model Context Protocol) template is boilerplate, according to Anthropic's `build-mcp-server` skill. It ships with the template because `McpAgent`, Cloudflare's wrapper for MCP servers, uses Durable Objects for session state. The developer does not interact with them directly.

```jsonc
"durable_objects": {
  "bindings": [{ "class_name": "MyMCP", "name": "MCP_OBJECT" }]
}
```